`tunnel-client` is the tunnel client in the Claude Enterprise MCP tunnel stack. At runtime it connects outbound to two hostnames, `elm.relay.anthropic.com` and `maple.relay.anthropic.com`, on port 443 over TCP. These are long-lived connections, so outbound access to both hostnames is needed while the tunnel is running.